**A user of my agent typed "login feels slow lately, any idea why?" With Anthropic's autonomy prompt on, won't Claude Fable 5.1 just start rewriting code?**

The block tells it not to. The autonomy system prompt block for Claude Fable 5.1 says to go ahead without asking on reversible actions that follow from the original request, and to stop only for destructive actions or real scope changes that are the user's decision. It also carves out your case:

```text
Exception: when the user is describing a problem, asking a question, or thinking out loud rather than requesting a change, the deliverable is your assessment. Report your findings and stop. Don't apply a fix until they ask for one.
```

For the login question, the intended output is a diagnosis, and a fix waits until the user requests one.